**Entities and relations without labeled data**

Labeling text spans as PERSON, ORG or LOC and then classifying span pairs into relation types has traditionally meant two stages, named-entity recognition and relation extraction, each needing labeled examples per domain. One request to Claude per document can return both the entities and their relations, provided the response is held to a schema through structured outputs. That is how extraction works in Anthropic's Claude Cookbook guide "Knowledge graph construction with Claude".